**`subagents.inline_agents` and `workflows.inline_agents`**

`subagents.inline_agents` and `workflows.inline_agents` are two switches in the `multiagent` block of Claude Managed Agents (beta). The first decides whether the session's agent can define an inline agent, meaning an unsaved one, when it delegates. The second decides whether a workflow, a program that runs many agents in the background, can define inline agents, writing a system prompt for each. Both are on by default with the `multiagent_20261001` type, which is not available on Amazon Bedrock.